**Postmortem: an overflow model that added no capacity**

*Background.* A research agent on the Claude API ran on Claude Fable 5.1 (`claude-fable-5-1`). When it reached its rate limit, a handler retried the same conversation on Claude Fable 5 (`claude-fable-5`). Both IDs remain served and selectable, so the handler passed review.

*Finding 1: the limit was shared.* Claude Fable 5.1 and Claude Fable 5 draw on one rate-limit pool, so the retries competed with the traffic they were meant to relieve. Priority Tier was raised as a remedy and ruled out, because neither Claude Fable 5.1 nor Claude Fable 5.2 offers it.

*Finding 2: reasoning was lost on retry.* Thinking blocks hold the model's reasoning from earlier turns. Those written by Claude Fable 5.1 are bound to their producing model. Only Claude Mythos 5.1, Claude Fable 5.2 and Claude Mythos 5.2 can also read them, and every other model drops them. Claude Fable 5 therefore continued each retried conversation without those blocks.

*Action.* Overflow now goes to `claude-fable-5-2`, the preferred Fable ID for new work. Claude Fable 5.2 has a rate limit of its own, and it reads earlier models' thinking blocks on the Claude API and, where offered, Google Cloud Vertex AI.

*Constraints on the new handler.* The move works in one direction only. No model released before Claude Fable 5.2 reads its thinking blocks, Claude Fable 5.1 included, so a conversation that overflows stays on Claude Fable 5.2 until it ends. It also stays in the same account, because Claude Fable 5.2's blocks work only in the account that produced them or one linked to it.